**My laptop has plenty of RAM, so memory can't be why the Claude Code install hangs in my Docker Desktop build, right?**

It still can be. With Docker Desktop, build containers share the memory allocated to the Docker Desktop virtual machine, so that allocation is the limit to look at. Open **Settings > Resources** in Docker Desktop, raise the memory limit, and run the build again.

Check your Dockerfile too. The other fix for a Claude Code install that hangs in Docker is to set a working directory ahead of the installer:

```dockerfile
WORKDIR /tmp
RUN curl -fsSL https://claude.ai/install.sh | bash
```